Rules on where confidential, client or privileged data may be sent sit in an AI policy alongside data residency, the retention terms of vendors and the training-on-data posture, all grouped as Data handling. Questions about staff education, meaning who must be trained, on what cadence and with what consequences for non-completion, are grouped as Training and certification. A user can pick either one, as item 5 or item 6, from the scope checklist in Anthropic's policy-starter skill, which ships in the ai-governance-legal plugin of the claude-for-legal GitHub repository.